A platform administrator at a game studio, Lucía, reaches Claude through Google Cloud (Anthropic managed). She needs to look up one revision of a skill from her terminal and is unsure where her project and workspace values belong.

For the Get Skill Version request on Google Cloud (Anthropic managed), both go in the URL, and a gcloud access token authenticates the call:

```bash
curl https://claude.googleapis.com/v1/projects/$ANTHROPIC_GOOGLE_CLOUD_PROJECT/locations/global/workspaces/$ANTHROPIC_GOOGLE_CLOUD_WORKSPACE_ID/invoke/v1/skills/$SKILL_ID/versions/$VERSION \
    -H 'anthropic-version: 2026-10-21' \
    -H "Authorization: Bearer $(gcloud auth application-default print-access-token)"
```

The host is `claude.googleapis.com`. The project follows `projects/`, the location is `global`, and the workspace ID follows `workspaces/`. After `invoke` comes the path `/v1/skills/$SKILL_ID/versions/$VERSION`. The output of `gcloud auth application-default print-access-token` becomes the bearer token in the `Authorization` header.